To disable chat sharing for a whole organization on Claude Team or Enterprise, an admin goes to the Sharing section of Organization settings > Data and privacy. The step has a side effect: Share chats externally is switched off along with it, and outsiders who could view shared chats don't regain that access. Neither that setting nor Share chats with everyone in your organization has any effect while sharing is disabled. The top-level switch that governs both is named Share chats.